Newly hired to run IT at a construction group, an administrator inherits a Claude subscription from a predecessor who left no notes. Before budgeting, she needs to work out which billing rules apply to it.

On Claude Enterprise, the seat names give the answer, and they appear in Organization settings > Organization and access. Chat and Chat + Claude Code seats mean the organization has the legacy usage-based seat types, where usage is billed at API rates separately from seat fees. "Standard" and "Premium" seats mean the older seat-based plan, with a flat monthly fee per seat that includes a usage allowance. Both legacy setups move to the single Enterprise seat at their next renewal. If she is still unsure, she can ask the person who set up the account or the Anthropic account manager.